Bartholomew operates self-hosted workers for managed-agents sessions and wants his own scheduling logic between claiming a job and running it. Some jobs also move from one process to another partway through.

In the Anthropic Go SDK he can iterate `environments.WorkPoller` himself in place of calling `worker.Run(ctx)`. Two steps matter: turn `AutoStop` off, and pass each item's details to the worker built with `environments.NewEnvironmentWorker`. In this code `work` is the item from the poller:

```go
worker.HandleItem(ctx, environments.HandleItemOptions{
	WorkID:         work.ID,
	EnvironmentID:  work.EnvironmentID,
	SessionID:      work.Data.ID,
	EnvironmentKey: environmentKey,
	WorkSecret:     work.Secret,
})
```

`HandleItem` sets up the workdir and skills, runs his tools and keeps the item alive until the session is done. For a handover from a process that already sent heartbeats for the item, he passes the last `last_heartbeat` that process got as `ExpectedLastHeartbeat`.